**If a Claude Tag code channel is started from another Slack channel, it picks up all of that channel's settings, right? Model, reply mode and everything?**

No, the contribution is narrower. The channel that a code channel was started from is its parent channel, and a parent channel contributes `instructions` and `environment_id` only. It is not a source for `enabled`, `guest_policy`, `model` or `reply_mode`.

In the Claude API's beta Claude Tag responses, the `sources` object names the settings level behind each value. A value that comes from the parent appears there with `type: "slack_parent_channel"`. That source carries a `slack_channel_id`, which identifies the parent channel and starts with `slch_`.